Re-reading a cached prefix is cheap when a read costs $0.25 USD per million tokens, or 0.025x a $10 input price. Writing is dearer: $20 per million for the 1-hour prompt cache and $12.50 for the 5-minute one. Anthropic measured the effect and found that `max_tokens: 0` keep-alive re-reads undercut the 1-hour premium, except with 45-minute pauses, where they cost more. These launch rates, along with $50 per million output tokens, are those of Claude Fable 5.1; other models price cache reads differently.